App assignment is the recommended way to pilot Claude's Microsoft 365 connector with a small group before an enterprise-wide rollout. First the connector is enabled: Team and Enterprise Owners do this in organization settings, while individual plan users can connect directly. A Microsoft Entra Admin then completes pre-consent setup. Next, Microsoft Entra Enterprise App assignment restricts access to specific users or groups, for example only "IT Security Test Group." The groups are expanded progressively for a gradual deployment.